A sourcing manager at a bicycle importer hears that import duties may change. Her chief executive asks what that would do to the business and whether moving production closer to customers would be wiser than keeping the current suppliers.

Optilogic, which connects Claude to a supply chain design platform, addresses these questions in three of the capabilities on its Claude Marketplace listing. It says it can run what-if scenario analysis on network design and sourcing models, model the impact of tariff scenarios, and design and compare network strategy across sourcing, manufacturing, distribution and nearshoring scenarios. Nearshoring means moving production or supply to a nearby country. The manager could treat the duty change as a tariff scenario and the relocation as a nearshoring scenario, then compare the resulting network strategies. A free or paid Optilogic account is required.